For an example of a financial tracking spreadsheet that combines formulas with data validation, a developer can turn to Anthropic's Excel Demo, a Claude Agent SDK sample intended only for local development. The relevant Python script lives in `agent/` and is launched there, with Python 3.9 or later and the folder's environment in place:

```bash
python create_budget_tracker.py
```

This example goes by the name Budget Tracker.